**Asking Claude to re-read a page whose references have expired**

Element references in the browser use tool on the Claude API are best-effort, and highly dynamic pages, such as ones that re-render on scroll, might not expose stable ones. If your executor can't match a requested reference to anything on the current page, it should say so and point to the fix. A suitable message is `Error: ref_3 is stale or not found on the current page. Re-read the page to get fresh references.` Send that string as `content` in a `tool_result` with the call's `tool_use_id`, `"toolset_name": "browser"`, and `"is_error": true`. This is the stale or unknown element reference error.